# Runbook: Supervising a Long-Running Message Batch (Claude API, Rust)

**Scope.** This runbook covers a service written with the Anthropic Rust SDK that submits an evening Message Batch, a set of Claude API requests sent together, and waits for it to finish. All calls use `let batches = client.messages().batches();`.

**At submission.** Confirm that the batch id was recorded. The service prints it directly after creating the batch:

```rust
let mut batch = batches.create(requests).await?;
println!("Created {}", batch.id);
```

Checking status, fetching results and canceling all require this id, so copy it to durable storage.

**While waiting.** The expected behavior is a check about once a minute:

```rust
while batch.processing_status != MessageBatchProcessingStatus::Ended {
    tokio::time::sleep(std::time::Duration::from_secs(60)).await;
    batch = batches.retrieve(&batch.id).await?;
}
```

Every pass replaces `batch` with what `retrieve` returns, and the loop exits once `processing_status` equals `MessageBatchProcessingStatus::Ended`. The 60-second interval is an example value rather than a requirement.

**If the batch is still running in the morning.** That alone is no sign of a fault. Processing can take up to 24 hours, so compare the elapsed time with that figure before escalating.

**If the work is no longer needed.** For instance, the team may have replaced the prompts with a better set. Stop the batch by id:

```rust
batches.cancel(&batch.id).await?;
```

**If the service is being set up in a new crate.** The sleep in the waiting loop depends on Tokio's `time` feature. Run `cargo add tokio --features time` before adding the loop.

**After the loop exits.** Hand over to the results stage, which begins with `batches.results(&batch.id).await?`.